Two routes free a classic claude.ai project (`is_coordinated: false`) of its chats so that a Claude Enterprise organization can delete it. A chat can be moved out of the project from claude.ai, or it can be deleted for good through the Compliance API:

```
DELETE /v1/compliance/apps/chats/{claude_chat_id}
```

As long as any chat stays attached, Delete project responds with 409, `"type": "invalid_request_error"`, and a message that the project "cannot be deleted as it has chats attached to it. Delete or detach all chats, and try deleting the project again."